**How to get a typed result from a TypeScript agent with Zod**

These steps use structured outputs in the TypeScript Claude Agent SDK, a feature in which an agent finishes its task by returning JSON validated against a schema. Zod is the library that defines the schema.

1. Describe the data with `z.object({...})` and derive a TypeScript type from it with `z.infer`.
2. Convert the definition to JSON Schema and pass `{ target: "draft-7" }`. The SDK validates with draft-07 and rejects any schema that declares a newer version, and Zod's default target is draft 2020-12.
3. Hand the converted schema to `query()` under `options.outputFormat`, with `type` set to `"json_schema"`.
4. Wait for a message of type `"result"` whose subtype is `"success"`, whose `is_error` is false and which carries `structured_output`.
5. Run `safeParse` on that value, and read `parsed.data` only when `parsed.success` is true.
6. Put the whole loop inside `try`/`catch`. After yielding an error result, such as `error_max_structured_output_retries`, a single-shot `query()` throws.

```typescript
import { z } from "zod";
import { query } from "@anthropic-ai/claude-agent-sdk";

const FeaturePlan = z.object({
  feature_name: z.string(),
  summary: z.string(),
  risks: z.array(z.string())
});
type FeaturePlan = z.infer<typeof FeaturePlan>;

const schema = z.toJSONSchema(FeaturePlan, { target: "draft-7" });

try {
  for await (const message of query({
    prompt: "Plan how to add dark mode support to a React app.",
    options: { outputFormat: { type: "json_schema", schema } }
  })) {
    if (message.type === "result" && message.subtype === "success" && !message.is_error && message.structured_output) {
      const parsed = FeaturePlan.safeParse(message.structured_output);
      if (parsed.success) {
        const plan: FeaturePlan = parsed.data;
        console.log(`Summary: ${plan.summary}`);
      }
    }
  }
} catch (error) {
  console.error(`Session ended with an error: ${error}`);
}
```